**Telling Claude that a tool run failed**

A function that Claude requests through the Claude API can hit an error when your application runs it. The `tool_result` block, which carries the outcome back to Claude inside a user message, has a true-or-false flag for that case. The value is `True` when an error occurred and `False` when the tool produced its result successfully. In Python, the flag is the `is_error` key of the block's dictionary:

```python
"is_error": True   # an error occurred
"is_error": False  # the tool ran successfully
```